A regional manager at an insurance broker is surprised that a colleague outside her team opened a Claude usage report through a link, names included. She asks the IT administrator when access was widened.

The Compliance API logs such changes as `claude_insights_report_sharing_updated` in the feed at GET `/v1/compliance/activities`. The event is recorded when an organization admin, or the delegate who ran the Smart Report (a member allowed to run reports on a limited scope), changes its sharing. Sharing covers two things: which organization members may open the report by link, and whether they may open the rendering that attributes findings to individual members.

The administrator finds the report through `report_id`, checks `added_account_ids` and `removed_account_ids` for members gained or lost, and reads `attributed_view_allowed` to see whether recipients may open the attributed rendering after the change.